**Four ways to misconfigure browser member tools**

A misspelled member name is the simplest mistake: the Claude API refuses any key that isn't the name of a browser use member tool. The second is adding a setting other than `enabled` or `defer_loading` to a member. The third is mixing values, so that `defer_loading` differs among members that are enabled. The fourth is switching everything off, leaving no member enabled. Each one yields an `invalid_request_error` before Claude runs, and each concerns the `configs` field of the `browser_toolset_20260801` entry in `tools`.